**The six events of a Claude Messages API stream**

When the Claude Messages API (`POST /v1/messages`) streams a response, the reply arrives as a series of events. The union type for these events is `RawMessageStreamEvent`, and each event names its kind in a `type` field. There are six kinds. Three describe the message as a whole, and three describe a single content block, which is one piece of the reply such as a passage of text or a tool call.

The message-level events differ in how much they carry. `message_start` has a `message` field that holds a Message object. `message_delta` has two parts. Its `delta` object contains `container`, `stop_details`, `stop_reason` and `stop_sequence`, any of which can be null. Its `usage` object, of type `MessageDeltaUsage`, reports billing and rate-limit usage. `message_stop` has no field other than `type`.

All three block-level events include a numeric `index`. `content_block_start` pairs the index with a `content_block`, and `content_block_delta` pairs it with a `delta`. `content_block_stop` holds the index and its `type`, and nothing more.

The `content_block` in a `content_block_start` event takes one of twelve forms:

- Text: TextBlock
- Reasoning: ThinkingBlock, RedactedThinkingBlock
- Tool calls: ToolUseBlock, ServerToolUseBlock
- Web results: WebSearchToolResultBlock, WebFetchToolResultBlock
- Code execution results: CodeExecutionToolResultBlock, BashCodeExecutionToolResultBlock, TextEditorCodeExecutionToolResultBlock
- Tool search results: ToolSearchToolResultBlock
- Container uploads: ContainerUploadBlock

A stream reader that expects every block to be a TextBlock covers one case of the twelve.